**I need Claude completely off in Slack, DMs included. Which switch does that?**

Use **Enable Claude Tag in Slack**. Go to the Claude Tag admin settings at `claude.ai/admin-settings/claude-tag`, and you'll see it at the top of the page. With it off, Claude is off in every channel and in direct messages as well.

Similar-looking switches won't do this job. **Respond in all channels** (or **Respond in channels** on the Team plan) and the workspace and channel enable switches act on channels, and one-to-one direct messages from members who have connected a Claude account keep working when those are off.